Overnight, an auction house's cataloguing app submits lot descriptions for an agent to reformat, and something on the company's Linux machine has to stay ready to run the agent's commands at any hour.

An always-on environment worker for a Claude Managed Agents self-hosted sandbox (beta) does this. With the Claude API and the `ant` CLI, the developer exports the environment's key and ID, creates a working directory and starts polling:

```bash
export ANTHROPIC_ENVIRONMENT_KEY="sk-ant-oat01-..."
export ANTHROPIC_ENVIRONMENT_ID="env_..."
sudo mkdir -p /workspace && sudo chown "$USER" /workspace
ant beta:worker poll --workdir /workspace
```

The worker reads both variables and keeps polling its queue until it is stopped. `/workspace` is the path to use on Linux because Anthropic's cloud sandboxes keep skills and repositories there. If `--workdir` is left out, the worker uses the current directory.